Jin, a computer science student, is building a class project with Claude Code in the terminal and letting it act without prompts. Under one tool call he sees only a dim row, `Not run · auto mode's check had no usable answer`, and he would like the actual wording behind it.

That row can stand in for a `gave no verdict` denial, which means auto mode got no usable verdict from server-side classifier review. In an interactive session, pressing `Ctrl+O` opens the transcript viewer, where the denial text can be read in full. The text may name a category in parentheses, such as `(timed out)`, when Claude Code could determine one.

If Jin would rather decide on each action himself than depend on the review, he can switch out of auto mode and approve the actions personally.